Directory stores are a Files API option for self-hosted Claude Managed Agents servers that run on one host, where the feature is in preview. They carry a limitation when the store changes: once the server uses a different store, files left in the former directory return a `500` error. The error lasts until the server is switched back to that directory. Because files aren't moved to the new store, the directory needs to be kept. An earlier bucket differs, since the server can still read one that it has access to.